**CLAUDE.md locations and load order**

CLAUDE.md, the persistent instructions file for Claude Code, can exist at three scopes:

- Project scope: `./CLAUDE.md` or `./.claude/CLAUDE.md`
- User scope: `~/.claude/CLAUDE.md`
- Organization: managed policy

No file overrides another. Claude Code concatenates every CLAUDE.md it discovers into context, ordered from the broadest scope to the most specific one.